A market-stall jeweller wants to confirm that her payment processors took the right fees, and one of her accounts is a manual bank with no feed into Xero. The month-end-prep skill in Anthropic's Small Business plugin covers both needs. In Step 3, Claude matches reconciled processor lines to the processor's settlement report net-to-net, for fee verification. The settlement CSV path is kept for a processor with no bank feed, or for when the owner wants fees checked.

Some payouts have no bank line at all, either because the feed is not set up or because the bank is manual. Such a payout falls back to the CSV match described in the skill's paypal-settlements.md reference.